The Canvas API is the part of the Zoom Video SDK that lets the SDK render video directly to an application's window. The Windows video-rendering example in the Zoom plugin, found in Anthropic's `knowledge-work-plugins` repository, calls it the "recommended approach" for standard video applications. In that example, the application gets a user's canvas and passes a window handle, an aspect setting and a resolution when it subscribes:

```cpp
user->GetVideoCanvas()->subscribeWithView(hwnd, aspect, resolution);
```